**Q: We enforce SSO for Claude. Doesn't letting people use their Claude account to log in elsewhere open a back door around it?**

No back door opens on the Claude side. Signing in to other apps with Claude, a beta feature, doesn't bypass single sign-on (SSO). If your Team or Enterprise organization requires SSO, users still log in to Claude through it, including when they use their Claude account to get into another app. The other app's own login requirements are a separate matter. To require SSO in that app as well, configure it in that app's admin settings.